While browsing a public portal of single-cell datasets, a lung biologist finds a reference that suits his samples and wonders whether a trained model comes with it.

According to the scArches guide in the scvi-tools skill of Anthropic's bio-research plugin, many CellxGene datasets (https://cellxgene.cziscience.com/) provide pre-trained models. That is many and not all, so the guide says to check the dataset's documentation for model availability. Where a model exists, the example workflow has three parts. He downloads the reference dataset and the model, loads the model as scANVI, and maps his own query data onto it:

```python
model = scvi.model.SCANVI.load("cellxgene_model/")
```

Mapping follows the guide's usual scArches steps, `prepare_query_anndata` and `load_query_data` followed by fine-tuning. When no pre-trained model is available, the guide's advice is to train scANVI from scratch.